**I'm several messages into a self-hosted Claude Code session and my MCP server's tools still aren't there. Should I just keep waiting?**

No. A server that merely missed the session's short connection waits lacks tools on the first turn and gains them later. When the tools are missing on later turns too, check whether the server reached the session at all. For a self-hosted environment (public beta on Team and Enterprise plans), ask Claude in a session to list its MCP tools, and confirm the server was added with `--scope user`. On a bare-process runner, restart the runner after adding it, since host config is read once at startup. Also look for a runner startup warning about an entry whose `type` wasn't recognized, because the runner drops such entries.